**Passing a beta through the request body on AWS**

A beta value sent inside the request body is how one AWS route turns on summaries that are generated while a Claude conversation continues. The value to include is `compact-2026-09-04`, and the feature it unlocks, background compaction, is still in beta. This arrangement applies to calls made with the InvokeModel API on Amazon Bedrock (bedrock-runtime).